Session threads, the per-agent threads of a multiagent session in Claude Managed Agents, are in beta under the header `managed-agents-2026-04-01`. The beta is offered on the Claude API, Amazon Bedrock, Claude Platform on AWS, and Claude Models on Google Cloud (Anthropic managed). Among the supported models are `claude-fable-5-2`, `claude-mythos-5-2`, `claude-opus-5-6`, `claude-sonnet-5-6`, `claude-haiku-5-5`, `claude-opus-4-8`, `claude-sonnet-4-6`, `claude-haiku-4-5-20251001` and `claude-opus-4-5-20251101`.